Before moving a codebase to Claude 4.7 or a later model, find any use of the extended thinking parameter that those models answer with a 400 error. The string to search for depends on the SDK language:

| Claude SDK | Name in code |
| --- | --- |
| C# | `BudgetTokens` |
| Go | `BudgetTokens` |
| Java | `budgetTokens` |
| PHP | `budgetTokens` |

Each entry is that language's spelling of the Claude API parameter `budget_tokens`.